**Our TypeScript job drives a desktop with Claude, and a crash leaves the connection hanging open. Where should cleanup go?**

Put it in a `finally` block around the tool runner loop. With the beta computer toolset in the Anthropic TypeScript SDK, your driver is an instance of a `BetaAbstractComputerToolset20260801` subclass, and `await desktop.close()` shuts it down. A `finally` block runs whether the loop completes or throws partway, so the driver closes in both cases:

```typescript
try {
  const runner = client.beta.messages.toolRunner({
    model: "claude-opus-5-6",
    max_tokens: 1024,
    tools: [desktop],
    messages: [{ role: "user", content: "Open the calculator and compute 17 * 23." }]
  });
  for await (const message of runner) {
    console.log(message);
  }
} finally {
  await desktop.close();
}
```

Here `client` is an `Anthropic` instance and `desktop` is the driver you constructed before the `try`.